**Permission mode and model for a Desktop scheduled task**

The permission mode and the model for a Claude Code Desktop scheduled task are both selected in the toolbar of the instructions box, the box in the **New scheduled task** dialog where the user writes what Claude should do when the task runs. Picking a permission mode is optional: when it is left unchanged, the task's runs follow the user's Claude Code settings.